`latest_version_id` is a read-only String on the `anthropic_skill` data source of the Anthropic Terraform provider, which is in public beta. It holds the ID of the newest Skill Version, and that version is what `latest` references resolve to. The attribute is always set, for the reason that a Skill holds at least one version.

```hcl
output "latest_version_id" {
  value = data.anthropic_skill.example.latest_version_id
}
```